A Java logistics chatbot has a debug helper that dumps per-request settings such as the timeout, plus the Foundry resource in use. On v3 of the Anthropic Java SDK (Claude API version `2026-10-21`), the compiler can't find any of the `get...` methods it calls.

Those getters lost their prefix and now return an `Optional`. In v2 they returned the value itself, or `null` when there was none.

| Class | v2 | v3 |
| --- | --- | --- |
| `FoundryBackend` | `getResource()` | `resource()` |
| `RequestOptions` | `getResponseValidation()` | `responseValidation()` |
| `RequestOptions` | `getTimeout()` | `timeout()` |
| `RequestOptions` | `getFollowRedirects()` | `followRedirects()` |
| `RequestOptions` | `getFallbackState()` | `fallbackState()` |
| `RequestOptions` | `getOpenTelemetry()` | `openTelemetry()` |

Renaming alone is not enough. The variable types change too, and null checks become `isPresent()` checks:

```java
Optional<String> resource = backend.resource();
if (resource.isPresent()) {}
```